**AWS SigV4 signing for List Memories (Amazon Bedrock)**

AWS SigV4 signing authenticates the example curl request for List Memories in the Claude API beta on Amazon Bedrock. The `--aws-sigv4` option names the region and `bedrock`, `--user` supplies the access key ID and secret access key, and the `x-amz-security-token` header carries the session token.

```bash
curl https://bedrock.$AWS_REGION.amazonaws.com/anthropic/v1/memory_stores/$MEMORY_STORE_ID/memories \
    -H 'anthropic-version: 2026-10-21' \
    -H 'anthropic-beta: managed-agents-2026-04-01' \
    --aws-sigv4 "aws:amz:$AWS_REGION:bedrock" \
    --user "$AWS_ACCESS_KEY_ID:$AWS_SECRET_ACCESS_KEY" \
    -H "x-amz-security-token: $AWS_SESSION_TOKEN"
```